To keep an agent's toolset while removing both web tools in the Claude Managed Agents beta, list each tool by name with `enabled` set to false:

```json
"configs": [
  { "name": "web_fetch", "enabled": false },
  { "name": "web_search", "enabled": false }
]
```

The default permission policy is written elsewhere, under `default_config`, for example as `{"permission_policy": {"type": "auto"}}`. Both settings belong to the same object in the `tools` array of the CreateAgent body, the one whose `type` is `agent_toolset_20260401`.